**Auto mode for Claude Opus 4.6 and Sonnet 4.6 on third-party providers (Claude Code 2.1.328)**

Auto mode, one of Claude Code's permission modes, was extended in version 2.1.328 (November 19, 2026) to Claude Opus 4.6 and Sonnet 4.6 on Amazon Bedrock, Google Cloud's Agent Platform, Microsoft Foundry and Claude apps gateway. Interactive sessions with no permission mode set started in it. The same release changed plan mode and Bash prompts for these two models on third-party providers to use and offer auto mode, matching newer models. `disableAutoMode` turns off both of those behaviors.